**Vague and specific problem reports: a before-and-after guide for agentic coding tools**

Anthropic's article "How to scale agentic coding across your engineering organization" says that descriptions such as "this isn't working" or "the button is too big" leave an AI without enough information to help effectively. Its examples show what a better report contains.

**A visual defect**

Before: "the button looks weird"

After: "the login button extends 20 pixels beyond the container border on mobile screens"

For user interface issues, the article also advises taking screenshots to accompany the precise description.

**A failing API call**

Before: "this isn't working"

After: "Expected: API returns 200 status with user data. Actual: Returns 401 with 'invalid token' message."

Here the improvement comes from stating expected and actual behavior clearly.

**What else belongs in the report**
- Complete error information: the full message, the stack trace and the specific action that triggered the issue. Terminal output or browser console errors can be copied directly into the session.
- The environment: operating system, language versions, framework details and relevant dependencies.
- The file contents that matter: the specific code, configuration or data tied to the issue.

**A check before sending**

Anthropic observes that many developers expect immediate mind-reading and grow frustrated when results miss the mark, and that the skill of communicating with AI tools comes with practice. Its suggested test is to imagine a colleague reading the request. If that colleague would not understand it, work out what they would ask and include the answers from the start.